Server-side language models are supported by Apple's Foundation Models framework on four OS releases, each in beta: watchOS 27, visionOS 27, macOS 27, and iOS 27. Claude participates in the framework as such a model, so an app needs one of these systems, along with the beta of Xcode 27. These are the platform requirements for the Swift package Claude for Foundation Models, itself a beta.